`Permission denied` followed by sign-in methods such as `(publickey)` looks like a failure, but when testing an SSH or SFTP server for the Claude Desktop older-servers change it means no update is needed for chats and tasks. A password prompt, a prompt to trust the server and a successful sign-in mean the same. Claude for Government and Claude Desktop on third-party (3P) administrators get these results from the following `ssh` check, filling in the real host and port and repeating it after every server change:

```bash
ssh -o "KexAlgorithms=-diffie-hellman-*,mlkem*,sntrup*" -o "HostKeyAlgorithms=-ssh-dss*,ssh-rsa*" -p 22 git.example.com
```